An interface designer wants Claude to try out a prototype site that has a menu appearing under the pointer and a slider that must be dragged. She needs to know what pointer control is on offer.

The `browser-use-demo` in Anthropic's claude-quickstarts repository shares its mouse actions with computer use, which provides general desktop control. The difference is that they accept either a `coordinate` or a `ref`, an identifier for a page element. The click actions are `left_click`, `right_click`, `middle_click`, `double_click` and `triple_click`. `hover` moves the cursor without clicking, for tooltips and dropdowns, which covers her menu. `left_click_drag` drags from `start_coordinate` to `coordinate`, which matches the slider. For fine-grained mouse control there are `left_mouse_down` and `left_mouse_up`.